**When does a mismatch surface? A failure catalog for self-hosted Claude Managed Agents**

A self-hosted server sends model calls to an inference provider, set by `inference.provider`. When an agent asks for something that the provider setup can't deliver, the problem shows up at one of three moments.

*At request or save time.* Two cases fail right away. Setting `inference_geo`, the field that pins where inference runs (`inferenceGeo` in Java and PHP, `InferenceGeo` in C# and Go), is refused on every provider except `anthropic`. Setting `speed` to `"fast"` (`Speed` in C# and Go) for a model on which the server doesn't accept fast mode makes the save fail with `fast speed not supported for model`.

*During turns.* If the server accepts fast mode for a model but the provider doesn't serve it that way, the agent saves cleanly and its turns can fail. Omit `speed` unless both the server and the provider support it.

*Never, unless you look.*

| Situation | What happens | What to do |
| --- | --- | --- |
| Provider or gateway format lacks `web_search` or `web_fetch` | The agent runs without the tool, which its definition still lists | Supply web access with a custom tool or an MCP server |
| Server moved off `anthropic` while agents pin a region | Agents run and show the region, but the server ignores it | Check beforehand that the new provider runs in that region |
| Server stops accepting fast mode, for example after a provider switch | Existing agents drop to standard speed | Recheck fast mode support for each model |
| A fallback model answers a classifier-declined request on `anthropic` | No event is emitted | Retrieve the session, which shows the fallback model's ID if it wrote the latest reply |